**Reading a production day from top to bottom**

Someone opening the daily HTML report meets the header first, then Safety, then the freshness line. Today's decisions comes fourth. Exceptions follow, one card each, drawn from the whole data window. The Day / Week / Month control is sixth, and after it sits a list of exactly three items headed "What this report can't show yet". Data problems and the footer close the report. This nine-part sequence is the layout of the short Operations page, which the morning-plant-pulse skill in the Claude for Manufacturing plugin produces.